**Exercises: building valid requests for Claude Managed Agents and the Admin API**

**1.** A client sends `agent-memory-2026-07-22` and lists memories in a Claude Managed Agents memory store:

```
GET /v1/memory_stores/{memory_store_id}/memories?depth=3&path_prefix=/notes
```

Find two faults.

*Solution.* The header, added July 2, 2026, accepted `depth` only as `0`, `1` or omitted, and `3` returns a `400` error. It also required `path_prefix` to end with `/`, as in `/notes/`, which matches whole path segments and not a substring. Switching to `managed-agents-2026-04-01` is no fix, since that header was scheduled to adopt the same rules on July 22, 2026.

**2.** A developer wants to create a Managed Agents session seeded with 60 `user.message` events. Does one `POST /v1/sessions` request suffice?

*Solution.* It does not. The `initial_events` parameter, introduced July 22, 2026, took up to 50 events, of the types `user.message` and `user.define_outcome`. A non-empty list within that limit would start the agent loop in the same call.

**3.** Where does an effort level go when creating a Managed Agents agent?

*Solution.* It goes inside the `model` object as `effort`, a setting that became available on July 22, 2026.

**4.** A script for a Claude Enterprise (claude.ai) organization reads groups and custom roles using an Admin API key with the `read:org_audit` scope. What else must it send?

*Solution.* The scope was enough for every user-management `GET` endpoint in the July 14, 2026 beta, but group and custom-role requests also required `anthropic-beta: ce-user-management-2026-07-13`.